**Field reference: the revocation request that unlinks a Claude user**

An app ends a sign-in connection, its lasting link to a user's Claude account, with a POST to `https://auth.claude.com/v1/oauth/revoke`. The endpoint is part of signing in with Claude, a Beta Service, so parameters can change. The body is JSON.

| Field | Value |
| --- | --- |
| `token` | The user's newest refresh token |
| `client_id` | The app's client ID |
| `client_assertion_type` | `urn:ietf:params:oauth:client-assertion-type:jwt-bearer` |
| `client_assertion` | The assertion itself |

The last two fields are the client authentication for a client that uses a client assertion. The word "newest" in the first row matters: each repeat sign-in with offline access ends the tokens issued before it, so an app should store just the latest refresh token per user and send that one.

In Python with `httpx`:

```python
import os
from pathlib import Path

import httpx

response = httpx.post(
    "https://auth.claude.com/v1/oauth/revoke",
    json={
        "token": os.environ["USER_REFRESH_TOKEN"],
        "client_id": "clid_01ABcDeFgHiJkLmNoPqRsTuV",
        "client_assertion_type": "urn:ietf:params:oauth:client-assertion-type:jwt-bearer",
        "client_assertion": Path(os.environ["CLIENT_ASSERTION_FILE"]).read_text().strip(),
    },
    timeout=10,
)
if not response.is_success:
    try:
        error = response.json().get("error")
    except ValueError:
        error = None
    code = error if isinstance(error, str) else ""
    raise RuntimeError(f"Revoke failed: {response.status_code} {code}")

print(response.json()["revoked_connection_ids"])
```

The assertion comes from a file whose path is in `CLIENT_ASSERTION_FILE`. On failure, the exception carries two items, the status code and the `error` string, which keeps the response body out of logs. On success, the code prints the IDs of whatever ended.

Treat the call as final. An unlink cannot be undone, whether it comes from this endpoint, from the Claude Console or from the user on claude.ai. Linking again takes a fresh sign-in with offline access approved, and that yields a new connection.